Which of these files belongs to which customer? A house-moving company starts one agent session per move to produce a packing checklist, and its developer has been matching checklists to moves by guessing from filenames.

The Files API can do the matching. For Claude Managed Agents (beta), the list call accepts a filter named `scope_id` that narrows results to a single session. In REST it is the query parameter `?scope_id=<session_id>`, and in the SDKs it is the `scope_id` argument of `files.list`.

Its value must be the session ID returned by `sessions.create()`, passed verbatim, such as `sesn_011CZx...`. The API validates the prefix, so the company's own move number or a shortened ID is no substitute. The request also needs the `managed-agents-2026-04-01` beta header, and the parameter is typed from `@anthropic-ai/sdk` 0.88.0 and Python `anthropic` 0.92.0.